**Your session has expired** is a Claude Desktop message that Claude for Government members see after the idle timeout passes. The timeout is set by the tenant, which is the agency's deployment of Claude for Government. The message is expected behavior and does not point to a fault on the device. Signing in again reconnects the app.